A landscaping company wants an agent that drafts garden quotes from site notes, and its developer has promised the owner a live demo. Scrolling terminal output won't show a non-programmer what the agent is doing.

Claude Managed Agents gives every session (one stateful run of an agent) a live trace view in the Anthropic Console, where tool calls and messages stream in as they happen. The address is `https://platform.claude.com/workspaces/{workspace}/agents/sessions/{session_id}`. Print it right after creating the session, as in this TypeScript:

```ts
// session is the result of client.beta.sessions.create(...)
console.log(
  `https://platform.claude.com/workspaces/${workspace}/agents/sessions/${session.id}`,
);
```

The `workspace` value must be the workspace that the API key belongs to. Use `default` only when that is the organization's Default workspace. Otherwise, use the workspace's ID.